# Briefing: The `sources` Attribute on a Claude Tag Slack Channel

**Subject.** The `anthropic_beta_claude_tag_slack_channel` resource in the Anthropic Terraform provider (public beta) describes a Slack channel set up for Claude Tag. It holds the settings the channel stores or, with `include_inherited`, the settings that apply in it.

**What `sources` does.** A setting's value comes from a settings level, such as the channel itself or its Slack workspace. The `sources` attribute is read-only and reports that level for each of six settings: `enabled`, `environment_id`, `guest_policy`, `instructions`, `model` and `reply_mode`.

**The levels under `sources.enabled`.** The origin of `enabled`, the Boolean for whether Claude is on, is described with one nested attribute per level:

- `default`
- `slack_channel`
- `slack_default`
- `slack_grid_channel`
- `slack_parent_channel`
- `slack_workspace`

Some of these carry an identifier. Both `slack_channel` and `slack_parent_channel` hold a `slack_channel_id` starting with `slch_`, and `slack_workspace` holds a `slack_workspace_id` starting with `slws_`.

**Instructions are reported as a list.** More than one level can contribute text to Claude's `instructions`, so `sources.instructions` lists every contributing level. The broadest level comes first, and the list follows the order in which the text is joined. When no level contributes any text, the list is empty.

**Reply mode has its own rule.** The `reply_mode` setting controls how Claude takes part in the channel. If the channel stores a reply mode, `sources.reply_mode` identifies the channel as the origin. If it stores none and `include_inherited=true`, the reported level is `default`.